**Scheduling the policy-monitor sweep**

The sweep in the `policy-monitor` skill (`ai-governance-legal` plugin, anthropics/claude-for-legal), which scans saved outputs for drift from the AI policy, is designed to recur weekly. Scheduled execution requires a scheduled-tasks integration that is not bundled with the plugin, so users set a recurring reminder in their own scheduler to run the command:

```
/ai-governance-legal:policy-monitor
```

After a sweep, the **Last policy sweep** and **gaps_found** fields in `## Outputs` of the plugin's `CLAUDE.md` are updated only once the human has acknowledged the results.